Every semester, a university's research office opens new Slack channels for funded labs, and a staff developer records Claude's setup for each one in a spreadsheet. The spreadsheet drifts out of date, and it can't say why a given setting applies in a given channel.

The Claude Tag API, released in beta on October 23, 2026 for Claude Enterprise organizations, can replace it. Its `/v1/organizations/claude_tag/` endpoints let a program:

- read and change Claude Tag settings on Slack channels and Slack workspaces,
- show which settings apply in a channel and where each comes from,
- attach Access bundles.

Calls use the `experimental-claude-tag-2026-10-21` beta header and an Admin API key that the primary owner creates in claude.ai with the `read:claude_tag` or `write:claude_tag` scope. The university must be a Claude Enterprise organization, because Claude Platform (Claude Console) organizations could not use this API.